"Newer probably means pricier," says the maintainer of a browser-extension marketplace, whose submission scanner looks for code defects with Claude Fable 5.1. Anthropic's internal defect-search benchmark shows the opposite for this upgrade. With each model running alone, Claude Fable 5.2 scored higher than Claude Fable 5.1 and cost less at each effort level:

| Effort | Score gain | Cost |
| --- | --- | --- |
| `low` | 3.6 points | 32% less |
| `medium` | 3.8 points | 37% less |
| `high` | 6.1 points | 21% less |

The largest score gain came at `high`, and the largest saving at `medium`. These figures reflect one benchmark at the list prices of the time, so the maintainer should run past submissions through both models and compare score and cost per task before switching.